Cleaning up after an experiment, Farida, an engineering manager, deleted the workflow files that let teammates summon Claude in comments. She then hovered over the button to remove Claude's app from the organization, remembering that her team still relies on automatic pull request reviews.

She is right to pause. The Claude GitHub App is used by the Claude Code GitHub Action, but other Claude features use the same app. When removing the Claude Code GitHub Action, uninstall the app only if it isn't serving another Claude feature, such as Code Review (automatic review on every pull request) or web auto-fix.

Farida's team uses Code Review, so she leaves the Claude GitHub App installed. A team that used the app for nothing else would uninstall it in the repository or organization settings, under GitHub Apps.